After upgrading her deployment dashboard's dependencies, Fatima notices new banner lines that begin with `PostToolUse:Bash says:`. She never wrote that phrase and searches her codebase for it without luck.

Claude Code adds the prefix. On Claude Code v2.1.227 or later, a hook's `systemMessage` can reach a TypeScript Agent SDK application as an `SDKInformationalMessage`, the text banner with `type: "system"` and `subtype: "informational"`. Each line is prefixed with the name of the hook, so Fatima can see which hook produced the text. How output surfaces is defined per hook event, so she should not assume that every hook's message arrives this way.

Her dashboard should show the message's `content` as plaintext at its `level`. The SDK's patch number tracks the bundled Claude Code version, so v2.1.227 corresponds to SDK v0.3.227 or later.